# Troubleshooting Claude Code command-line flags

### A flag is missing from `claude --help`

Command-line flags customize how Claude Code behaves, but the help output shows only some of them. A flag's absence from `claude --help` doesn't prove that it is unsupported.

### `claude -p` stops with `This session was started with`

This message can appear when a non-interactive `claude -p` run is combined with `--resume` or `--continue` to pick up an earlier conversation. To carry on under the account you are currently signed in with, add `--allow-account-switch`:

```bash
claude -p --continue --allow-account-switch "query"
```

The flag requires Claude Code v2.1.341 or later. On an older version, run `claude update` first.

### `--add-dir` won't accept a path

`--add-dir` gives Claude additional working directories in which to read and edit files, as in `claude --add-dir ../apps ../lib`. Every path is validated and has to exist as a directory, so check for typos and for paths that point at files. Most network paths, including ones like `\\server\share`, can't be added.

### Configuration from an added directory isn't applied

This is expected. An added directory grants access to files, and most of the `.claude/` configuration inside it isn't discovered.

### Beta headers from `--betas` don't seem to apply

Two conditions govern this flag. It includes beta headers in API requests made with `-p`, and only API key users can use it. Confirm how you are authenticated with `claude auth status`, whose JSON output has an `authMethod` field, and compare your command with this form:

```bash
claude -p "query" --betas context-1m-2025-08-07
```